A fallback banner that stays in `system` after a model switch breaks the prefix check on Claude Fable 5.1, and so does a prompt that depends on which model answered last. The new text arrives together with thinking blocks minted under the old text. The Claude API reports `system_rerendered`, `tool_set_changed` or `tool_schema_changed` on the first Claude Fable 5.1 turn after the change. On a downgrade, the older model's intervening turn reports only the model drop.